**Three obstacles in Canto's move to an agentic operating model**

When the digital asset management company Canto reorganized its work around agents built on Claude, it ran into obstacles in people's experience, in process, and in data. CEO Wain Kellum described each in Anthropic's "Voice of the CEO" customer story.

The first was inexperience. Canto gave the whole company Claude, yet Kellum said that until someone has used the tool enough to understand what's possible, "access alone has little impact on productivity." A slow rollout was an option, but Canto wanted to move down the learning curve as fast as it could. Its People team started AI FYI, a program of weekly enablement, live share-outs, and a Slack community for trading learnings, successes, and failures. Managers were asked to raise Claude in their weekly 1:1s, and AI goals entered the performance cycle, which runs twice a year.

Process was the second obstacle. As the 3X productivity of early-adopting engineers spread, the existing product development lifecycle began to hold things up, and many steps had become bureaucracy. Canto responded with a new AI-driven lifecycle. Kellum's finding was conditional: speed need not cost quality, but workflows must be redesigned and AI tools must be allowed to do much more of the work. That in turn meant rethinking job responsibilities and how Product and Engineering partner.

The third was data, which Kellum called a meaningful problem for a legacy company not designed agentically from the start. The term "product" meant one thing in Salesforce, another in the finance system, and something else in the support systems, largely because vendors each use their own taxonomy. Agents cannot run reliably on self-contradicting data, he said, so Canto reconciled the systems. He advises planning for this work explicitly, since most AI roadmaps underestimate it.